A superintendent in a mid-sized U.S. district is drafting next year's technology budget and wants to give teachers an AI assistant, but there is no money left in the software line. She needs to know whether a district-wide option exists that costs nothing, and how long that would last.

On August 28, 2026, Anthropic made Claude for Teachers available to U.S. K-12 schools and districts as a free Enterprise offering. The free period has a fixed end: qualifying organizations pay nothing through July 30, 2028. Because the offer applies to qualifying organizations, the district has to be verified first. U.S. K-12 school and district leaders can verify their district to get started, and the superintendent can plan around July 30, 2028 as the date the stated free period runs through.